On a phone, the callback can arrive through an HTTPS address of your own that opens your app; if a browser opens it instead, your server there must throw away the code and send the user to an error page. On a desktop or in a CLI, the callback can arrive at a local address, and an SSH user forwards its port. In each case the address is the redirect URI, chosen by kind of app, for finishing the beta Sign in with Claude flow on the starting device.